A freelance translator on Claude's Pro plan heard in early September 2025 that Claude could now hand back finished Excel spreadsheets and PowerPoint decks. A colleague at an agency with a Team plan could already try it, and he wanted to know why he could not.

The reason was the rollout order. When Anthropic launched Claude's file creation feature on September 9, 2025, it was available as a preview for users on the Max, Team and Enterprise plans. Anthropic said Pro users would get access in the coming weeks. His colleague's Team plan was in the first group, and his Pro plan was scheduled to follow. An editor's note on the announcement adds that its mentions of Max from before October 30, 2026 include what are now the Max and Ultra plans.